**Q: With caching on, `usage.input_tokens` looks tiny. How do I see how full the context really is?**

Add three fields from the Claude API response's usage object: `input_tokens`, `cache_read_input_tokens` and `cache_creation_input_tokens`. With prompt caching on, most of the input is reported in the two cache fields, so `input_tokens` alone understates the context. In the Anthropic Python SDK, where `r` is the response:

```python
u = r.usage
seen = (
    (u.input_tokens or 0)
    + (u.cache_read_input_tokens or 0)
    + (u.cache_creation_input_tokens or 0)
)
```

The `or 0` treats an empty field as zero. One turn in the Claude Cookbook's cost optimization notebook (August 9, 2026) wrote 135,244 tokens to cache and read 13,237, nearly all of its 148,483-token total.